**Chatting with a Claude Managed Agents session from a script**

A script that runs without an interactive terminal splits the conversation with a Claude Managed Agents session into two steps. It sends the message with `ant beta:sessions:events send`, then reads the reply with `ant beta:sessions:events list`. A person at an interactive terminal can chat directly instead, using the `ant` CLI command `ant beta:sessions connect`.